Anthropic's open blueprint for commerce agents on Claude is a single repository that companies can fork, meaning copy and build on as their own. Anthropic describes it as its best practices from commerce teams. The repository holds two agents (a consumer agent and a merchant agent), four vertical implementations, each for one industry, and a Claude Code plugin for wiring the blueprint to a company's own catalog.